Soomin Syd Kim, project director at Brian Impact Foundation, explained in Anthropic's case study why generative AI suited her organization's work. "Most of the data we use in the philanthropy sector is unstructured, so it is perfect for GenAI and large language models," she said. She also noted that investors performing due diligence face a similar problem.